**Finding decided cases that resemble the one under review**

To ground a recommendation in earlier verdicts, the Claude Cookbook fraud review agent (Claude Managed Agents, MongoDB Atlas) looks up similar cases whose status is in `DECIDED_STATUSES`. The query comes from the pending record itself, as this Python shows:

```python
qvec = txn["embedding"]
query = txn.get("text", "")
```

Both values feed a hybrid vector and full-text search, merged by reciprocal rank fusion through `$rankFusion`, a stage that needs MongoDB 8.0+. The case being reviewed is dropped from its own results. The agent names the case in the required `transaction_id`, may set `k` (default 5), and calls `hybrid_search_similar_frauds`.